Priya leads a small team that wants an agent to click through a supplier's website and fill in order forms, and she is looking for a reference before anyone writes code. Anthropic's article "Best practices for computer and browser use with Claude", published on May 13, 2026, was written for developers in her position. It offers practical guidance on building computer and browser use integrations with the Claude model family, from simple configuration changes to more advanced integration patterns. Alongside the article, Anthropic released a new demo implementation. The demo encapsulates some of the practices the article describes and provides additional tools for developing on top of Claude's computer use capabilities. Priya can read the article for the reasoning behind each recommendation and study the demo to see some of those recommendations in working form.